Claude Platform on AWS and Claude Models on Google Cloud (Anthropic managed) are two connections that require Claude Desktop 19.9903.0 or later when used with the Enterprise Admin Console, Anthropic's hosted console for Claude Desktop 3P configuration. Claude Code outside Claude Desktop doesn't use these two connections, and the Claude for Microsoft 365 add-in can't connect through them.